**Who picks the model after a safety flag in Claude Code**

After September 28, 2026, a safety-related model switch in a Claude Code session with a pinned Opus model went to a model selected by the API, chosen per kind of flag, and not to the pinned one. This behavior came with version 2.1.284 and was specific to the Anthropic API. It affected sessions that pinned Opus through either `modelOverrides` or `ANTHROPIC_DEFAULT_OPUS_MODEL`.